**Our internal network is numbered from public IPv4 space that we own, and Claude Code's `/login` won't connect to the cloud gateway we host there. Is there a fix?**

Yes, in Claude Code v2.1.268 or later. Out of the box, `/login` connects to gateways on private addresses and to nothing else, which is why yours is turned away.

The managed setting `gatewayInternalNetworks` is made for this situation. In it you declare the public IPv4 blocks from which your organization numbers its internal network, and `/login` then accepts a cloud gateway located there. The key is unset by default. The acceptance is conditional: the connection has to be direct, and the machine's address on that connection has to fall in the same block as the gateway.